**Audience, algorithm, duration: what do I pass to boto3's `get_web_identity_token` for Claude?**

*Python. Just need working values, and which response key holds the token.*

For Workload Identity Federation with the Claude API, pass `https://api.anthropic.com` as the audience inside a list, sign with `RS256`, and request 300 seconds. The token comes back under the `WebIdentityToken` key. Create the STS client with a region, because the operation exists only on regional endpoints.

```python
import boto3


def get_sts_web_identity_token() -> str:
    sts = boto3.client("sts", region_name="us-east-1")
    resp = sts.get_web_identity_token(
        Audience=["https://api.anthropic.com"],
        SigningAlgorithm="RS256",
        DurationSeconds=300,
    )
    return resp["WebIdentityToken"]
```

This function is the token provider that the Anthropic Python SDK accepts as `identity_token_provider` in its federation credentials.